A talent coordinator in one time zone keeps losing days trying to schedule screenings with applicants who are asleep during her office hours. A colleague mentions an AI interviewer, and she asks what the AI does in such a system.

For micro1's recruiting platform, Anthropic's case study lists five jobs that Claude performs. It evaluates technical skills through dynamic conversations. It provides consistent, unbiased assessments. It creates anxiety-free interview experiences. It generates comprehensive interview reports. And it enables 24/7 candidate evaluation across time zones. The last item answers the coordinator's scheduling problem directly, because evaluation is available around the clock wherever the candidate lives. The descriptions "unbiased" and "anxiety-free" are the case study's characterization of how micro1's platform uses Claude.